**Opt in** is the button that appears on the program card in the Amazon Bedrock console once Anthropic approves an AWS account for offering zero data retention (ZDR) to end customers, the customers your company serves. Reach it by going back to **Trusted access programs** in the same AWS account. Click **Opt in**, then click **Opt in** a second time to confirm. All traffic that isn't eligible for ZDR must have left the account beforehand. If the button isn't shown, use the AWS CLI.